# Unrecognized values in the User Profiles API: three rules compared

A user profile in the Claude API's beta User Profiles API represents one end customer of a platform. Several of its types are open-ended: more values may be added, and each type has its own rule for a value that a client doesn't recognize.

| Type | Known values | Rule for an unknown value |
|---|---|---|
| `BetaUserProfileEnforcementStatus` | `unrestricted`, `pending`, `restricted`, `banned` | Read it as `restricted` |
| `BetaUserProfilePolicyAttestation` (its `type`) | `list`, `policy`, `unspecified` | Treat it as `unspecified` |
| `BetaUserProfilePrograms` (its keys) | One key per program | Ignore the key |

**Enforcement status** is Anthropic's enforcement status of the profile. A client that meets a fifth value handles the profile as `restricted`, not as `unrestricted`.

**A policy attestation** records an attestation together with how the platform established it, and `type` tells the variants apart. The type used to record one, `BetaUserProfilePolicyAttestationParams`, is narrower. It is the union of `BetaUserProfilePolicyAttestationListMatch` and `BetaUserProfilePolicyAttestationDefinition`, so a platform sends `list` or `policy`. The value `unspecified` belongs to the recorded type and is absent from the params type.

**Programs** are sets of capabilities or exemptions that Anthropic approves for the entity behind the profile, and `BetaUserProfilePrograms` reports the profile's standing in each one. Anthropic may add programs. This rule differs from the other two, since an unfamiliar program key is skipped instead of being mapped onto a known value.